# Troubleshooting: expected data is missing from the TypeScript Agent SDK stream

**No replayed user messages arrive.** Replays (`SDKUserMessageReplay`) need the `extraArgs` option set to `{ "replay-user-messages": null }`. With it set, you receive turns whose `origin` kind is `peer` or `channel` and the messages your app sends without `isSynthetic: true`. Check whether the message you're waiting for was sent with that flag.

**`local_command` is undefined on the result.** This `SDKResultMessage` field needs Agent SDK v0.3.268 or later. It appears on the success result of a turn that a command, such as `/compact`, completed without entering the agent loop. Any turn that did enter the loop lacks it, as does a send that ran no command. If the name is present but the arguments aren't, nothing is wrong: arguments are never included.

**`time_to_request_ms` is undefined.** The field, which counts milliseconds from the start of the turn until Claude Code sends the API request, is on success results only and requires Claude Code v2.1.162 or later. The SDK version tracks the Claude Code version it bundles, so install an SDK release with the same patch number or a later one.

**`request_sent_wall_ms` is undefined.** Three conditions must all hold: the result is on the success arm, the turn sent an API request, and `user_message_uuid` is present. The value is the dispatch time in epoch milliseconds, intended for joins against server-side timestamps.

**`first_stream_post_ms`, `first_stream_post_ack_ms` and `first_stream_post_wall_ms` never appear.** They require Agent SDK v0.3.260 or later, but upgrading won't add them to `query()` results. They measure the upload of a turn's first stream event, and Claude Code records them only when it streams a session to claude.ai, as with cloud sessions.